**Q: Fun surprise today: I typed `ultrathink` in Claude Code and the word turned rainbow-colored. Is that just decoration, or does it mean something?**

It means something. Besides adding an instruction to reason more deeply, the `ultrathink` keyword can raise that turn to the `xhigh` effort level, which gives deeper reasoning at higher token spend. In the terminal prompt, the word shows in rainbow colors when it can raise the turn.

The raise to `xhigh` works when you type the word in one of these places:

- The terminal prompt, with Claude Code v2.1.311 or later.
- VS Code's chat box, with v2.1.316 or later. The word also shows in rainbow colors there.
- A local session in the desktop app's Code tab, with v2.1.316 or later.